Among Opus, Sonnet and Haiku models, Anthropic SDK middleware supports thirteen model IDs. Middleware is the hook that runs developer code around the SDK's HTTP requests and responses.

- Opus: `claude-opus-5-6`, `claude-opus-5-5`, `claude-opus-5`, `claude-opus-4-8`, `claude-opus-4-7`, `claude-opus-4-6`, `claude-opus-4-5-20251101`
- Sonnet: `claude-sonnet-5-6`, `claude-sonnet-5-5`, `claude-sonnet-5`, `claude-sonnet-4-6`
- Haiku: `claude-haiku-5-5`, `claude-haiku-4-5-20251001`